**My understanding is that "Managed Agents on Bedrock" is still Anthropic's API underneath, so I call Anthropic and follow the regular guides. Right?**

No. On Amazon Bedrock, Claude Managed Agents is a beta that AWS operates and AWS bills. Your requests go to Amazon Bedrock, and you sign them with your AWS credentials. The SDK client sends them to this address, where `{region}` is your AWS region:

```
https://bedrock.{region}.amazonaws.com/anthropic
```

The regular guides need care as well. The other Claude Managed Agents guides describe the Claude API, so check what differs on Amazon Bedrock before you follow them. One example of a difference is that a new agent on Amazon Bedrock needs an inference profile ID and an IAM role.